Lucas builds tools for a bicycle rental company and wants to choose where the model behind his new agent runs. He searches the request body for a location setting for the model and finds none.

With Claude Managed Agents on Amazon Bedrock, the choice sits inside the model identifier. The `model` field of the beta Create Agent endpoint (`POST /anthropic/v1/agents`) takes an inference profile ID, such as `us.anthropic.claude-sonnet-5-5`. The prefix of that ID, such as `us.`, `eu.` or `global.`, decides where the model runs.

Lucas can send the ID as a plain string:

```json
"model": "us.anthropic.claude-sonnet-5-5"
```

He can also send it as `id` in an object, where it may be 1 to 256 characters long:

```json
"model": {"id": "us.anthropic.claude-sonnet-5-5"}
```

An ID without a geography prefix is refused with a 400 error.